Export an Admin API key once and the default Anthropic SDK client and the `ant` CLI find it without further setup:

```bash
export ANTHROPIC_API_KEY=sk-ant-admin...
```

How the key then reaches `/v1/organizations/*` depends on the release. Those that send API version `2026-10-21` place it in `authorization: Bearer`. A request log with no `x-api-key` line is therefore not a fault, since the Admin API takes an API key in either of the two headers.